**Switching Foundry hosts changes the models, not the API**

Going from Azure hosting to Anthropic hosting on Microsoft Foundry raises the number of models with adaptive thinking from 7 to 17, but it adds no further API for the feature. Adaptive thinking, in which Claude picks its own reasoning length for each request, is not listed for Managed Agents under either host. On both Foundry options, the route with "Available" status is the Messages API.